**Q: I ran `npm install -g @quickdesign/cli`, so Claude Code already has the QuickDesign skill, doesn't it?**

Not yet. The npm package bundles the Claude Code skill, but `init` does not run automatically after `npm install`. The recommended way to install the skill is:

```bash
quickdesign init
```

This copies the bundle into `~/.claude/skills/quickdesign/`, and Claude Code picks it up on the next session. The bundle consists of `SKILL.md` plus per-domain reference docs covering image, video, Spy Brands, Brand DNA and UGC pipelines.

To inspect or copy it manually, look in the bundled folder:

```
$(npm root -g)/@quickdesign/cli/skills/quickdesign/
```